**`spend_summary` in `SpendLimitIncreaseRequest`**

`spend_summary` is a field of the Claude API's `SpendLimitIncreaseRequest` object that holds either a `SpendSummary` or `null`. A `SpendSummary` is the per-member row of the effective-limit report served by `GET /spend_limits/effective`. It has nine fields: `actor`, `amount`, `auto_raise`, `currency`, `period`, `period_to_date_spend`, `scope`, `source` and `spend_limit_id`. The Deny Spend Limit Increase Request endpoint includes `spend_summary` in its response.